**Why "some students may struggle" fails**

A generated lesson that offers only a generic line like "some students may struggle" fails under the k12-teacher-skills rubrics from Anthropic and Learning Commons. Listing "misconceptions" alone is also too narrow, since that term implies incorrect beliefs. What the Pedagogy (P) criteria ask for is broader attention to points of difficulty, covering the patterns, the reasons they arise and a teacher move for each one. The evals README names this commitment anticipating struggle.